# Questions and answers: security of MCP tool schemas under SEP-2106

SEP-2106 is a Final Model Context Protocol (MCP) proposal, created on 2026-01-06, that lets a tool's `inputSchema` and `outputSchema` use the JSON Schema 2020-12 vocabulary. It is kept as a historical record, and the current MCP specification is authoritative.

**Does looser schema syntax mean looser checking?**
No. All tool inputs and outputs MUST still be validated against the schemas declared for them. JSON Schema validation already covers types, value constraints and required fields.

**How can a schema attack the network?**
Through `$ref`, the reference keyword, which JSON Schema 2020-12 allows to name an absolute URI. A naive resolver that answers each one with an HTTP request can be steered by a hostile tool definition into fetching arbitrary URLs. Reaching an internal metadata endpoint is server-side request forgery (SSRF), and pulling oversized payloads to drain resources is fetch amplification.

**Which references must not be followed?**
Those that resolve to a network URI, meaning anything besides a same-document JSON Pointer such as `#/$defs/Foo` or an internal `$anchor`. Implementations MUST NOT dereference them automatically, that is, in the ordinary course of validation or schema processing when no operator has explicitly acted.

**Can a schema with only local references still do harm?**
Yes, by consuming CPU. Composition keywords (`anyOf`, `oneOf`, `allOf` and `if`/`then`/`else`) together with `$defs` can be combined in pathological ways that are costly to validate.

**What limits that cost?**
Implementations SHOULD set reasonable bounds so that a malicious definition cannot become a denial-of-service vector against the validator. Examples are a maximum schema depth, a cap on the total number of subschemas, and a time budget for each validation.